A market research analyst has a job with several distinct parts: gathering material, analyzing figures, and drafting a report. His developer colleague would like specialists to handle the parts at the same time, and wants to see afterward who did what.

Multiagent orchestration in Claude Managed Agents fits that arrangement. Anthropic introduced it at Code w/ Claude SF 2026. A lead agent can delegate to specialist subagents, which work in parallel on a shared filesystem. Each subagent has its own model, its own prompt, and its own tools, so the gathering, analysis, and drafting roles can be configured differently. The whole flow is traceable in the Claude Console, which answers the wish to review the work afterward. Anthropic's recap dated May 12, 2026 said the feature was available to all developers on the Claude Platform.